The recommended pattern for a Zoom Contact Center app, as given in the Zoom plugin's guide "Contact Center App Lifecycle and Context Switching," has six steps, and the first three handle setup. Step one configures the SDK with engagement capabilities. Step two queries the initial context and status. Step three subscribes to engagement context and status change events. The pattern's goal is an app that keeps in-progress work when agents switch engagements.